Following where a document stands and keeping hold of the ones already signed are both tasks that a Claude user can do through a single plugin. "Track document status and manage signed documents in one place" is how the marketplace listing words the feature. It belongs to Jotform Sign, which creates, shares, and edits e-signature documents inside Claude.